Car owners book oil changes through a garage chain's chat assistant. One Python client serves everybody, and the developer wants each call's trace to show which customer chat it belongs to without building a fresh client from scratch per chat.

In the Anthropic Python SDK, the OpenTelemetry conversation ID can be set for a single call. `with_options()` returns a copy of the client, and the copy carries `conversation_id` in its `open_telemetry` option:

```python
message = client.with_options(
    open_telemetry={**client.open_telemetry, "conversation_id": "conv_42"}
).messages.create(
    model="claude-opus-5-6",
    max_tokens=1024,
    messages=[{"role": "user", "content": "Hello, Claude"}],
)
```

Here `client` is the shared `Anthropic` client, and `"conv_42"` stands for the garage's own chat identifier. The `**client.open_telemetry` unpacking is needed because `with_options()` replaces the whole `open_telemetry` option. Spreading the current settings first carries them into the copy, and the conversation ID is added on top.